A translation service onboards only a few enterprise clients a year and has no automation for it. Its operations engineer matched a client last week, and Anthropic has since published a newer list.

He can mark the client for Enterprise Frontier Safeguards (EFS) by hand in the Claude Console, provided he is an Organization Admin. On the User profiles page at `https://platform.claude.com/user-profiles`, he either follows **Add user profile** or opens the client's existing profile and turns on **EFS eligible**.

The version needs attention. **Eligibility list version** preselects the newest list, but his match used an older one, so he must select that older version himself.

This route doesn't suit creating a profile for a customer who buys API access from the platform, since the Console can't set `access_type`.